**Q: I assumed making a custom Skill for Claude meant writing all the files by hand. I'm not technical. Am I out of luck?**

You can have Claude write the files. With code execution and file creation turned on in Settings > Capabilities > Skills, describe the Skill, a reusable package of instructions and references, in an ordinary conversation. Tell Claude what the Skill should do and when it should activate. For a design skill, the triggers might be requests for presentations, spreadsheets, HTML artifacts, PDFs or anything visual. Then name the frameworks, standards and processes Claude should follow, and list the reference files you want included, such as a design interrogation checklist, a technique catalog and a library of design exemplars. Claude builds the Skill from that description.